Moving a Claude multiagent loop from experiment to real workloads changes the machinery that executes it, for instance by adding sandboxing, durable storage, and a subagent cap. The design inside that machinery stays as it was. System messages still remind the model of the mode, the tool description still grants ongoing consent to fan out, a journal is still kept, and a second wave still verifies results. All four patterns come from the orchestration mode example.